**MCP integrations without skills**

An MCP integration, which connects Claude to a service, leaves its users with several problems when it has no skills, according to Anthropic's "Complete Guide to Building Skills for Claude". Users connect it but don't know what to do next. They file support tickets asking "how do I do X with your integration". Each conversation starts from scratch, and results are inconsistent because users prompt differently each time. Users also blame the connector when the real issue is workflow guidance.